# From branch to pull request: the order of events in a Claude Cookbooks contribution

This sequence follows a change through the anthropics/claude-cookbooks workflow described in its CONTRIBUTING.md.

**At the start**, the contributor creates a feature branch named `<your-name>/<feature-description>`:

```bash
git checkout -b alice/add-rag-example
```

**Before committing**, three quality checks are run. Two use ruff, a Python linter and formatter, and the third validates the notebooks.

```bash
uv run ruff check skills/ --fix
uv run ruff format skills/
uv run python scripts/validate_notebooks.py
```

An execution test is optional at this stage and needs an API key. It takes the form `uv run jupyter nbconvert --to notebook --execute <notebook> --ExecutePreprocessor.kernel_name=python3 --output test_output.ipynb`.

**At the moment of commit**, the pre-commit hooks run automatically. Installed earlier with `uv run pre-commit install` (or `pre-commit install`), they format code with ruff and validate notebook structure. A failing hook means fixing the issues and committing again. Each commit should be atomic, holding one logical change, with a clear, descriptive message that references an issue when applicable.

**Before pushing**, three slash commands that work in both Claude Code and GitHub Actions CI can surface problems. `/notebook-review skills/my-notebook.ipynb` gives a comprehensive notebook quality check, `/link-review README.md` validates links (the command covers markdown and notebooks), and `/model-check` verifies that Claude model usage is current.

**At the end**, the branch is pushed and the pull request is opened from the command line or the GitHub web interface:

```bash
git push -u origin your-branch-name
gh pr create
```